**Microphone selection for dictation in Claude for M365**

Dictation in Claude for M365 lets the user choose which microphone captures a spoken prompt. The control is attached to the microphone icon in the chat input: hover over the icon, then click the arrow that appears. Like dictation as a whole, this option belongs to the desktop versions of Excel, PowerPoint, Word, and Outlook, for organizations using direct Claude authentication.